**If I quit Claude Desktop, everything it started on the remote server dies with it, doesn't it?**

Not necessarily. On a Linux or macOS remote machine, an SSH session's Claude Code process runs under a helper process that Claude Desktop installed, and both can carry on after Desktop disconnects or quits. The cutoff is 30 days: when Desktop hasn't connected for that long, the helper stops and ends every Claude Code process running under it.

They can stop earlier in some cases, such as when you archive a session while connected, or when systemd-logind's `KillUserProcesses` setting ends your processes at logout on Linux.